**Design note: a bug-fixing agent that uses git without holding git credentials**

*Goal.* An Agent SDK agent in a container edits a repository, and an engineer approves the edits before they are kept. The agent needs authenticated access to the remote repository.

*Options for credentials.* Agents often need access to services besides the Claude API, such as git repositories, databases and internal APIs. The two main ways to provide it are custom tools (an MCP server or custom tool) and traffic forwarding through a TLS-terminating proxy.

*Decision.* We use the custom tools approach. A git MCP server accepts the agent's commands and forwards them to a git proxy on the host, outside the agent's security boundary. That proxy adds authentication and then contacts the remote. No TLS interception is involved, and the agent sees only the tool interface, never the credentials.

*Keeping credentials out of mounts.* The design fails if the same secrets arrive through the filesystem. `~/.git-credentials` contains Git passwords or tokens in plaintext, so it is excluded or sanitized before anything is mounted. The same applies to `~/.aws/credentials` (AWS access keys), `~/.config/gcloud/application_default_credentials.json` (Google Cloud ADC tokens), `~/.azure/` (Azure CLI credentials), `~/.docker/config.json` (Docker registry auth tokens) and `~/.kube/config` (Kubernetes cluster credentials).

*Review step.* The workspace is an overlay filesystem. The agent's writes leave the underlying files untouched and land in a separate layer, which the engineer inspects and then applies or discards.